**Debugging With and Without Connectors in the Engineering Plugin**

The `/debug` skill in the Engineering plugin of Anthropic's knowledge-work-plugins repository runs a structured session of four steps (reproduce, isolate, diagnose, fix) to find and fix issues systematically. Like the plugin's other commands, it works standalone and does more with MCP connectors, which link it to a team's tools. The skill refers to those tools by placeholders: `~~monitoring`, `~~source control`, and `~~project tracker`.

The difference is easy to see in Step 2, Isolate. That step narrows down the component, service, or code path, checks recent changes (deploys, config changes, dependencies), and reviews logs and error messages.

**Standalone.** The user supplies the material. The skill advises sharing error messages exactly, since the precise text matters and a paraphrase loses it. It also advises mentioning what changed, because recent deploys, dependency updates, and config changes are top suspects.

**With `~~monitoring` connected.** Claude is told to pull logs, error rates, and metrics from around the time of the issue. It is also told to show recent deploys and config changes that may correlate with the problem.

**With `~~source control` connected.** The instruction is to identify recent commits and PRs (pull requests) that touched the affected code paths, then to check whether the issue correlates with a specific change.

**With `~~project tracker` connected.** Claude searches for related bug reports or known issues. Once the fix has been identified, it creates a ticket for that fix.

Each set of actions is conditional on its own connector, so the tracker actions, for instance, apply only when a project tracker is connected.